The retention mode of an AWS account has to be `aws_review` before a platform can serve Claude Fable models or Claude Opus 5.6 on Amazon Bedrock to end customers who don't use Enterprise Frontier Safeguards (EFS). A platform is a company that serves Claude to its own customers. The mode is set separately in each Region that the platform uses. If requests from these end customers are retained, Amazon stores and reviews them.

```bash
aws bedrock put-account-data-retention --mode aws_review --region us-east-1
```